**Q: I'm writing a client for the Claude API's workspace rate limit endpoints. Which named types should I look for in the beta reference?**

The Claude API's beta workspace rate limits reference defines these three:

- `BetaWorkspaceRateLimitValue` is an object.
- `BetaWorkspaceRateLimitUpdateValue` is also an object.
- `BetaWorkspaceRateLimitType` is the rate limiter type, with nine possible values that include `"fast_itpmca"`, `"fast_otpm"` and `"input_tokens_per_minute"`.

They appear in the same reference as two endpoints. List Workspace Rate Limits lists a workspace's rate limits, and Set Workspace Rate Limits sets or clears rate-limit overrides for one rate-limit group in a workspace.